**`actor.deleted`**

`actor.deleted` is a boolean on each row of `GET /v1/organizations/analytics/user_cost_report`, the legacy per-user cost report for Claude Enterprise organizations. It is true in two situations: the account has been deleted, or the user is no longer a member of the organization or its associated organizations. The second case covers a removed membership and deprovisioning through the identity provider. Even when the flag is true, `user_id` stays populated so that the cost can be reconciled.